**`allowedEgressHosts` and the Chat analysis sandbox**

`allowedEgressHosts` is the host list that sets which hosts sandbox commands can reach in Chat in Claude Desktop on third-party (3P). It applies to advanced file analysis, where Claude runs code against attachments in an isolated local VM. Commands there can connect to the listed hosts. An unset or empty list allows no host, with one exception: a command-line tool that a plugin adds can still reach the hosts its plugin declares. Sandbox network access needs Claude Desktop 2.42304.0 or later.